Six fields describe each unidentified counterparty address pulled from TRES Finance for the contacts export: `accountIdentifier` and `displayName`, the transaction counts `inflowTxCount` and `outflowTxCount`, and the fiat amounts `inflowFiatValue` and `outflowFiatValue`. They come back inside `results`, next to a `totalCount` for the whole set. This is the field selection that `tres-export-3rd-party-contacts`, a skill of the TRES Finance plugin for Claude Code, makes on the `accountTxsSummary` GraphQL query.